**Q: Our organization prepends its own plugin in Claude Code. If it and the agents-md plugin both change the instruction files, who wins?**

The organization's plugin wins. Both work through `prompt.context`, the Claude Code event that hands a hook the list of instruction files and takes back a changed list. The agents-md plugin, built into Claude Code, uses that event to add `AGENTS.md` files or, in `managed-only` mode, to drop project, local and user files.

An organization's prepended plugin on `prompt.context` sits above agents-md, so it has the last word on which instruction files are used.